A podcast producer asks his developer to capture session sound inside their Windows app. He wants the combined mix, each guest separately, and shared audio.

The Zoom Video SDK for Windows defines a virtual speaker, `IZoomVideoSDKVirtualAudioSpeaker`, whose three callbacks match those needs:

```cpp
virtual void onVirtualSpeakerMixedAudioReceived(AudioRawData* data_) = 0;
virtual void onVirtualSpeakerOneWayAudioReceived(AudioRawData* data_,
                                                IZoomVideoSDKUser* pUser) = 0;
virtual void onVirtualSpeakerSharedAudioReceived(AudioRawData* data_) = 0;
```

Each callback receives an `AudioRawData*`, the SDK's raw audio object holding a 16-bit PCM buffer. Only the one-way callback also passes an `IZoomVideoSDKUser*`, so the developer uses it to file audio under the right guest. The mixed and shared callbacks carry no user argument. These signatures come from the Windows API reference in the partner-built Zoom plugin.